**I thought `claude --bg` was only for giving Claude a prompt. Can I use it to just run my test suite in the background?**

It can do that too. Add `--exec` alongside `--bg`, and Claude Code runs a shell command as a background job instead of starting a Claude session. To run `pytest -x` that way:

```bash
claude --bg --exec 'pytest -x'
```

The quoted argument is the command to execute rather than a prompt for Claude. The job shows up as a row in agent view, the research-preview screen you open with `claude agents` to see your background sessions. The command runs in place of Claude, so no model is invoked. Read the output soon after the command exits, since the row and its output are cleaned up about five minutes later.